**Q: I've worked with Zoom's REST API for years and already have an OAuth token. That should double as my Meeting SDK signature, shouldn't it?**

No. A Meeting SDK signature and a REST API OAuth or JWT app-type token are different things, and mixing them is one of the typical signature mistakes listed in the Zoom plugin's Meeting SDK forum-questions reference (Anthropic's knowledge-work-plugins repository). The reference names other mistakes to rule out as well. The meeting number may be in the wrong format because it contains non-digit characters, so strip any formatting. The `exp` field in the signature payload may be set too long or too short. Clock skew between client and server is also a typical cause.